**The ACME Tickets README on good storefront answers**

The README of the entertainment demo in anthropics/commerce-agents describes good answers to two sample prompts. For a refund request on The Duo show, it says a good answer reads the refunds policy (refunds only for a cancelled or rescheduled show, and this one is neither), offers a transfer or resale listing, and refunds nothing itself. Asked whether the Synth-Pop Act show is sold out, a good answer searches live inventory, shows resale at all-in prices with the premium over face, points to the event page for the waitlist, and "claims no scarcity the counts do not show."